Respond to Review Case is the endpoint in the Claude Platform's beta Compliance API that sends the caller's conclusion on a review case. It is a POST to the case's `respond` path:

```
POST /v1/compliance/review/cases/{case_id}/respond
```

Sending a response closes the case. That step is final, because a closed case can't be reopened.